The Legal Builder Hub keeps its trust policy in two places, one for the installer and one for people. A readable summary goes under `## Sources I trust` in the practice profile. The enforced version lists a `mode:`, the `registries:` (the user's own plus the default), the `publishers:` (GitHub owners or orgs named by the user or owning the trusted registries), the `connectors:` and the `licenses:`. That version is `allowlist.yaml`, which the `legal-builder-hub` plugin's `cold-start-interview` skill writes according to the schema in `skill-installer/references/allowlist.md`.